Claude for Law School Clinics, a plugin in Anthropic's anthropics/claude-for-legal repository, treats each thing it produces as a draft for student analysis and attorney review, and each draft is "marked, gated, and logged." The work is divided three ways: the plugin scaffolds it, a student reasons through it, and a supervising attorney reviews it. Its README states that nothing leaves the clinic without passing through the supervision model that the professor chose at setup.